**Teammates in my Claude Code agent team keep wrapping up before lint passes. Is there a checkpoint I can hook into, ideally with a matcher for just one teammate?**

The checkpoint exists: the `TeammateIdle` hook event runs when an agent team teammate has finished its turn and is about to go idle. It is built for quality gates, such as demanding that lint checks pass or confirming that output files exist before the teammate stops working. Exiting with code 2 sends your stderr message to the teammate as feedback and keeps it working.

A matcher won't help, though. `TeammateIdle` hooks don't support matchers and fire on every occurrence. To target one teammate, have your script read `teammate_name` from the hook input.